**Q: Selecting "Connect" on a connector in Claude for PowerPoint failed, but the connector list shows no error. Where did it go, and what should I check?**

Look at the card that "Connect" opens. In the Claude for M365 add-ins, an error from this sign-in step appears on that card and not in the connector list.

For deployments through Amazon Bedrock, Google Cloud Vertex AI, Microsoft Foundry or an LLM gateway, the diagnosis has two comparisons. Compare the MCP server behind the connector with the add-in's OAuth sign-in requirements. Then compare the server's authorization server with the add-in's CORS requirements for connectors, CORS being the browser's rules for cross-origin requests. If the server needs no authentication at all, "Connect" is offering a sign-in that the server can't complete.